A marketing agency's operations manager keeps a spreadsheet titled "who should use what." Copywriters need chat and web search, developers need the coding tool, and only account managers should reach the company's Google Drive through Claude. The spreadsheet enforces nothing.

On the Claude Enterprise plan, custom roles turn that list into actual access. A custom role is a set of permissions that grant or restrict specific capabilities, including chat, Claude Cowork, unified Claude, Claude Code, and web search. It also covers the connectors the organization has added, such as Slack or Google Drive. The manager can build a copywriter role, a developer role with Claude Code, and an account manager role that includes the Google Drive connector. These roles govern only members whose role is set to "Custom."